Similar names hide a real gap between the two Bedrock platforms. A developer who wants Claude Sonnet 5.6, Opus 5.6, Fable 5.2 or Mythos 5.2 to show progress updates (beta notes between tool calls) finds those models listed for Amazon Bedrock (bedrock-runtime) but not for its sibling. Only Claude Opus 5.5, Sonnet 5.5, Fable 5.1, Fable 5 and Mythos 5.1 appear on both, and those five make up the entire list for the Messages API on Amazon Bedrock.